The client-letter skill in the legal-clinic plugin of Anthropic's claude-for-legal repository describes its own output this way: "This is a student draft for supervising-attorney review, not a final letter." The skill explains that sending has legal consequences for the client and may constitute legal advice or communication on the client's behalf. A licensed supervising attorney reviews, edits and signs off before the letter leaves the clinic, and the skill says not to send without supervisor approval.